# How to carry an advisor workload from the Claude API to Claude Platform on AWS

The advisor tool pairs an executor model, which does the task, with a higher-intelligence advisor model, which supplies guidance mid-generation. These steps check whether such a workload can move to AWS unchanged.

**1. Confirm the feature and the API.** The advisor is available in beta on three platforms: the Claude API, Claude Platform on AWS and Claude Models on Google Cloud (Anthropic managed). Both the Messages API and Claude Managed Agents have beta support on the Claude API and on AWS, so the workload can stay on the API it already uses.

**2. Compare your models with the shared list.** The Claude API and Claude Platform on AWS both support these models for the advisor feature:

- Claude Fable 5.2, 5.1 and 5
- Claude Opus 5.6, 5.5, 5, 4.8, 4.7 and 4.6
- Claude Sonnet 5.6, 5.5, 5 and 4.6
- Claude Haiku 5.5 and 4.5

One comparison per platform is enough, because each of the two platforms has the same model list for the Messages API and for Managed Agents.

**3. Look for Mythos models.** Claude Mythos 5.2, Mythos 5.1, Mythos 5 and Mythos Preview appear on the Claude API for both APIs. None of them appears for Claude Platform on AWS, so switching between the Messages API and Managed Agents there doesn't help.

**4. Replace what is missing.** Suppose a Messages API request uses a Claude Sonnet 5.6 executor with `claude-mythos-5-1` as advisor. On AWS, `claude-opus-5-5` is an option, since it is on the shared list and Claude Sonnet 5.6 accepts it as an advisor.